**We tried a bundle of latency changes on our Claude API pipeline. A couple cost more, the rest don't. Finance only cares about the final number, so why would I show two?**

One number can't tell finance what the extra spending buys. If you report only the faster, more expensive configuration, the gains from the changes that added no cost disappear inside it.

Lead with two results side by side: the best at no more than today's cost, and the best within your cost limit. Give each its seconds, quality, cost per task and number of runs. The first shows what you get with no money added, and the gap between the two is the return on the extra dollars. When a single configuration wins both categories, say so.